**Stopping Claude from reusing a slow tool**

Say a migration tool has run once in the background, and Claude should not call it again in this conversation. Deleting its definition from later requests is the wrong move, because the Claude API responds with a 400 error even though the call ended long ago. Any tool whose call was made async stays defined for the rest of the conversation. The feature that prevents further calls is mid-conversation tool changes.